**Design note: an admin helper over three beta organization resources in the Anthropic TypeScript SDK**

Our helper module creates and lists federation issuers, organization invites and external storage. All three are beta resources under `client.beta.organization`, where `client` is an SDK client. This note records what they share and where the helper needs separate handling.

**Shared shape.** On each resource, `create({ ...params })` and `list({ ...params })` take a parameters object and no ID. Both use the resource's collection path, with POST for `create` and GET for `list`.

| Resource under `client.beta.organization` | Collection path | `create` returns | `list` returns |
|---|---|---|---|
| `federation.issuers` | /v1/organizations/federation_issuers | `BetaFederationIssuer` | `BetaFederationIssuersPageCursor` |
| `invites` | /v1/organizations/invites | `BetaOrganizationInvite` | `BetaOrganizationInvitesPage` |
| `externalStorage` | /v1/organizations/external_storage | `BetaExternalStorage` | `BetaExternalStoragesPageCursor` |

**Decision 1: write out each list type.** The names do not follow one template. Issuers and external storage return types that end in `PageCursor`, whereas the invites type ends in `Page`. The storage type also has a plural form, `BetaExternalStoragesPageCursor`, although its path segment `external_storage` is singular.

**Decision 2: keep the nesting depth per resource.** Invites and external storage hang directly off `client.beta.organization`. Issuers are one level deeper, at `client.beta.organization.federation.issuers`.

**Decision 3: expose single-item reads and edits for external storage.** The helper wraps `externalStorage.retrieve(externalStorageID, { ...params })`, a GET on `/v1/organizations/external_storage/{external_storage_id}`, and `externalStorage.update(externalStorageID, { ...params })`, a POST on that path. Each returns a `BetaExternalStorage`, the type that `create` also returns.